**Marking a refresh token as possibly used before sending it**

After a crash in the middle of a token refresh, nothing in memory says whether `auth.claude.com` already replaced the customer's refresh token, and a late resend can end the customer's link. Anthropic's Python sample for Linked billing, part of the Claude Platform OAuth beta, writes a hold to the secret store first and sends second. A later call finds the hold and fails with `RefreshOnHoldError`, so the token goes out no second time. The hold consists of two fields on the `ConnectionTokens` dataclass, set to `True` and `"lost"`:

```python
on_hold: bool = False  # True: the refresh token might have been used
hold_reason: str | None = None  # "lost" or "invalid_grant"
```